`FileTransferProgress` is the struct that reports file transfer progress in the Zoom Video SDK for Windows. Two of its three fields are sizes of type `unsigned long long`, named `transferredSize` and `totalSize`. The third, `percentage`, is a `float`. The Zoom plugin in the anthropics/knowledge-work-plugins repository defines it as follows among the file transfer structures of its Windows API reference.

```cpp
struct FileTransferProgress {
    unsigned long long transferredSize;
    unsigned long long totalSize;
    float percentage;
};
```